To report a score together with its interval bounds, a count and a significance flag, an adapter for the Claude API skill's hillclimb report fills in one small object:

```json
{ "score": 0.81, "ci_lo": 0.73, "ci_hi": 0.89, "n": 60, "significant": true }
```

Apart from the numeric `score`, each of these may be left out: the numbers `ci_lo`, `ci_hi` and `n`, and the boolean `significant`. The hillclimb state schema (v2) names this type `SplitScore`.